Linking one New York City public record to another calls for something the records have in common. An address can serve, as can a tax-lot ID, a district, or an identifier specific to one record source. These are the four means by which the Claude plugin Akil — New York City says, in its marketplace listing, that it helps connect records.